**Questions and answers: what data do the Claude agents draw on?**

Anthropic's financial services guide to building autonomous AI agents specifies different inputs and outputs for each use case. These questions cover four of its designs.

*What does Claude examine to find new kinds of fraud?*
Historical data stored in Amazon S3, analyzed through Bedrock's batch inference. The guide describes this pattern recognition and anomaly detection as extending beyond rule-based systems. Emerging patterns that Claude identifies are deployed through real-time monitoring agents. The system also takes in unstructured data, which the guide lists as customer communications, social media signals and dark web intelligence.

*What is known about a customer before a service conversation starts?*
The system analyzes previous interactions, account status and real-time sentiment to provide context up front. Amazon Connect sends the customer immediately to the right one of several specialized Claude agents, which cover areas such as disputes, loan applications and account inquiries.

*What goes into a personalized investment proposal?*
Claude agents combine macroeconomic indicators, market feeds via AWS Data Exchange and client data from CRM systems. The output is a customized proposal, plus client-ready reports with clear reasoning, backtested performance and risk scenarios.

*Where does knowledge about a legacy system come from?*
The guide names both written material and people. Claude analyzes runbooks, code comments and existing documentation, then synthesizes them into knowledge bases. Interactive sessions with experts produce training materials, architectural diagrams and technical documentation.